**An artifact app from my other Claude organization can't get permissions**

*I belong to two Claude organizations. I installed an artifact app that the other one owns, and it can't get notifications or full access. What do I do?*

Select the organization that owns the app, then install the app again. In the beta for installing artifacts as apps, an app owned by another of your organizations can't get app permissions or full access until you've done both.

App permissions cover notifications, keyboard shortcuts, a menu bar or system tray item, and floating over other windows. Full access means running programs and reading, changing, or deleting files without asking each time. One exception exists: app permissions you allowed earlier can stay until the app's next version.